**Exercise: spot the bug in two Claude Messages API requests**

Both Python snippets set effort, the parameter controlling how many tokens Claude spends on a response. Each has one problem. Assume `client = anthropic.Anthropic()` and a defined `messages` list.

**Request A**

```python
response = client.messages.create(
    model="claude-opus-5-6",
    max_tokens=4096,
    messages=messages,
    thinking={"type": "disabled"},
    output_config={"effort": "low"},
)
```

**Request B**

```python
response = client.messages.create(
    model="claude-opus-4-6",
    max_tokens=4096,
    messages=messages,
    output_config={"effort": "xhigh"},
)
```

**Answer A.** The call fails with a 400 error. Claude Opus 5.6 refuses a disabled thinking type, and choosing another effort level doesn't help, because the error occurs at all of them. The line is typical of code written for an earlier model with thinking off. The fix is to leave out the `thinking` field, which the C# and Go SDKs call `Thinking`.

**Answer B.** Claude Opus 4.6 doesn't support `xhigh`. It is one of three models, with Claude Sonnet 4.6 and Claude Mythos Preview, that support `max` without `xhigh`. Both levels together are found on Claude 4.7 and later models. Support for `max` ends with those two groups, so `claude-opus-4-5-20251101` has the effort parameter without `max`.

**A valid request for comparison.** This version runs Claude Opus 5.6 at `medium` effort, then goes through the content blocks and prints those whose type is text:

```python
client = anthropic.Anthropic()

response = client.messages.create(
    model="claude-opus-5-6",
    max_tokens=4096,
    messages=[{"role": "user", "content": "Explain when to shard a database"}],
    output_config={"effort": "medium"},
)

for block in response.content:
    if block.type == "text":
        print(block.text)
```